Whether a customer has gone quiet depends on how often that customer usually books. Measuring against each person's own median gap between jobs means that annual customers are not listed as quiet, while Bellhaven Apts, normally 4 months between jobs and now at 9 months, is. Such customers are ordered by lifetime spend and shown with their normal rhythm, current gap, spend and a note. Anthropic's small-business plugin lays out this table in the Okonkwo Mechanical example report for its review-reputation skill.